A community radio volunteer has written three small functions for a desktop playlist scheduler: one clicks at a point, one sends keystrokes, and one captures the screen. What remains unclear is where Claude states which point to click and which words to enter.

With the computer use toolset (`computer_toolset_20260801`) on the Messages API, used here with `claude-opus-5-6`, each requested action is a `tool_use` block, and its arguments sit in the block's `input` object. The `name` field identifies the member tool, the individual action being requested. These fragments show three members:

```json
{"name": "left_click", "toolset_name": "computer", "input": {"coordinate": [512, 742]}}
{"name": "type", "toolset_name": "computer", "input": {"text": "pictures of cats"}}
{"name": "screenshot", "toolset_name": "computer", "input": {}}
```

The click function reads `coordinate`, the keystroke function reads `text`, and the capture function is called here with an empty object.